**Q: Doesn't the `idle_prompt` matcher in Claude Code fire the instant Claude stops and waits for me?**

Not the instant it stops. According to the `hooks-patterns.md` reference of the claude-automation-recommender skill in the claude-code-setup plugin, `idle_prompt` fires when Claude is waiting for input and has been idle for 60+ seconds.

It is a matcher for Notification hooks. These hooks run when Claude Code sends notifications, and a matcher filters them by notification type so that a hook responds to a particular kind. Another matcher, `permission_prompt`, fires when Claude requests permissions. A configuration can give each of the two matchers its own command.